**Exercise with solution: splitting telemetry duties between roles**

*Problem.* An organization on Claude Platform on AWS uses telemetry destinations, which export telemetry from its workspaces. Decide which IAM actions three roles need: an owner who sets destinations up, an on-call engineer who tests and retires them, and an application team that moves its workspace in and out.

*Owner.* This role needs `CreateAccountTelemetryDestination` (`POST /v1/organizations/telemetry_destinations`) and `UpdateAccountTelemetryDestination` (`POST` on `/{id}`), both account-scoped and granted with `Resource: "*"`. Keep the role small. A destination can draw telemetry from all workspaces and all regions of the organization, so the owner must be trusted with all of it.

*On-call engineer.* Testing is `POST` on `/{id}/test` and retiring is `DELETE` on `/{id}`. A workspace ARN has no effect on either account-scoped action:

```json
{
  "Effect": "Allow",
  "Action": [
    "aws-external-anthropic:TestAccountTelemetryDestination",
    "aws-external-anthropic:DeleteAccountTelemetryDestination"
  ],
  "Resource": "*"
}
```

*Application team.* `AddTelemetryDestinationWorkspace` (`POST`) and `RemoveTelemetryDestinationWorkspace` (`DELETE`) authorize `/v1/organizations/telemetry_destinations/{id}/workspaces/{workspace_id}`. Unlike the other seven telemetry destination actions, they are not account-scoped and act on the workspace in the route. They help only when the destination's **Workspaces** option is **Selected**. For an **All except** list, the change needs `UpdateAccountTelemetryDestination`, so the team asks the owner.

*Follow-up.* How would a fourth role be barred from all writes? Denying `Create*`, `Update*`, or `Delete*` falls short, since adding and removing workspaces stays possible. The deny must cover all six actions assigned above: `CreateAccountTelemetryDestination`, `UpdateAccountTelemetryDestination`, `TestAccountTelemetryDestination`, `DeleteAccountTelemetryDestination`, `AddTelemetryDestinationWorkspace`, and `RemoveTelemetryDestinationWorkspace`.